Aisha's project depends on packages from her company's own registry. When she set up a cloud environment for Claude Code on the web, the install step in her setup script needed credentials for that registry. She nearly pasted a token straight into the script.

Claude Code 2.1.353, released December 18, 2026, added `with-network-secrets` for cloud environment setup scripts in Claude Code on the web. Placed before a command, it lets that command use the environment's network secrets, such as those for a company's own registry.

Aisha edits the install line of her setup script:

```bash
with-network-secrets npm install
```

The prefix goes before a command, so she adds it to each line in the script that has to reach the company registry and leaves the other lines as they were.